**Q: I want no new Claude Tag conversations in any channel shared across our Enterprise Grid workspaces. Is there one switch, and does it kill everything instantly?**

There is one switch, but it doesn't end everything. Go to **Claude's access > Channels > Slack** and turn off the enable switch at the top of the **General** tab. In channels shared across Grid workspaces, Claude Tag then leaves new mentions from any workspace unanswered, even where a workspace's or channel's own switch is on.

Expect two side effects. Threads Claude has already joined can keep running, and so can routines. The switch also reaches beyond shared channels: it stops Claude in your other channels, except in workspaces and channels whose own switch is on.